The reg-gap-analysis skill in the privacy-legal plugin of Anthropic's claude-for-legal repository asks "What's actually new?" as part of scoping a regulation. Its stated reasoning is that many "new" state privacy laws are 90% CCPA with tweaks. The skill therefore directs Claude to identify the delta, meaning the difference between the new law and what the company already complies with, rather than the full text.